Marcus runs a pet food shop and asks his back-office assistant for the trend in repeat purchases, then for the day his best-selling kibble will run out. The repeat-purchase query comes back empty, and the run-out date has to be calculated. Anthropic's anthropics/commerce-agents repository handles both cases in the merchant agent's `performance-insights` skill. A series that the backend does not hold, whether it shows up as an error, an empty series or a different metric name than the one requested, is to be reported as unavailable, along with the question that this leaves open. A figure that the agent works out from returned data, such as a run rate, a shortfall or a sell-out date at the current pace, is to be shown with its inputs beside it. Marcus should hear that the repeat trend is unavailable and see the numbers behind the sell-out date.